Before a call with a long-standing customer, an account manager needs to decide whether to offer a renewal on different terms. The relevant history is spread over several of her company's systems, and she has limited time to open each one.

Glean Assistant is the part of Glean, a partner product in the Claude Marketplace, built for this kind of question. According to Glean's listing, the Assistant uses Claude models and brings together information from connected systems. It does so to help employees find answers and make informed decisions using company knowledge. The condition is that the systems are connected to Glean, since that is where the Assistant draws its information. The listing presents the Assistant as helping the employee decide, so the renewal choice remains with the account manager.